**Manual provisioning and the upkeep it leaves to you**

Manual provisioning is the mode of Anthropic's Helm chart for Claude Platform MCP tunnels (research preview) that skips Workload Identity Federation. In it, credential maintenance is the operator's job: rotating the tunnel token in the Claude Console, signing new server certificates with `openssl`, and updating the Kubernetes Secrets that hold both. The alternative mode, programmatic access, moves that work into the chart. There, a `helm upgrade` rotates the token atomically and a CronJob renews the server certificate, although monitoring expiry remains your responsibility.